Text that varies on each request, such as a current timestamp, defeats Claude API prompt caching if it sits ahead of a cache breakpoint, because the prefix no longer matches. History changes have a similar effect: each time context editing runs, the cache breaks again. The API itself can cause a divergence by dropping a thinking block, after which the messages cache differs starting at that block. Dynamic content, context-editing passes and dropped thinking blocks are the content-side cache-breakers to check in a conversation.